**Q: It drives me nuts re-explaining my background and preferences every time I open a new chat. Does Claude hold on to any of that?**

It does, in several ways that Anthropic's Claude product overview groups under "Don't start over." Memory remembers context from past conversations. Projects keep context, instructions and files organized by project. Instructions for Claude is where you set preferences that apply across every conversation. Beyond those three, the overview says Claude repeats a saved skill your way; a skill is something you teach Claude and can record and share with your team. A preference you want everywhere belongs in Instructions for Claude, while files and directions for one body of work belong in a project.